Mei set up Datadog in Claude Tag in a hurry. The form accepted the API key with the second key field left empty, so she assumed that she was done. Now, when a developer asks Claude about a latency dashboard or the state of a monitor, Claude can't read it.

The empty field is **Claude's application key**, which takes the Application key from Datadog. The Claude Tag connect form marks it as optional and doesn't require it, but reading metrics, monitors, and dashboards does require it.

The setup that Mei needs has both keys. She creates an Application key in Datadog under the same service account as the API key and restricts it to read-only roles, since it carries the read scopes. That key belongs in **Claude's application key**, alongside the API key in **Claude's API key**.